**When the first draft of a site falls short**

A first version of a webpage that lacks something is a starting point for further prompts. The person reviews the page, identifies the gaps and asks for those specific improvements in the same conversation. Getting to the final result can take this cycle of assessing and prompting again, which is what iteration means when designing a page with Claude.